Grouped queries to the Claude API's beta Get Artifact Activity endpoint return up to 100 rows per page unless told otherwise, and a caller can pick any size between 1 and 1000. Ungrouped queries have no page size, since the whole artifact-type result set comes back at once. The setting that controls this on `GET /v1/organizations/analytics/artifacts`, when `group_by[]` is present, is the `limit` parameter.

```text
group_by[]=rbac_group_id
limit=250
```